**Looked for a `.compaction()` setter on `MessageCreateParams` in the Rust crate for Claude, and also `.context_management()` won't line up with my imports. What am I missing?**

Compaction, a beta feature, is configured as a context management edit. You create a `BetaContextManagementConfig`, add a `BetaCompact20260112Edit` to it, and pass it to `.context_management(...)`. All four types below come from `anthropic::types::beta::messages`. That includes `MessageCreateParams`, which has no `Beta` prefix, so make sure you aren't importing the one in `types::messages`.

```rust
use anthropic::types::beta::messages::{
    BetaCompact20260112Edit, BetaContextManagementConfig, BetaMessageParam, MessageCreateParams,
};

let params = MessageCreateParams::new("claude-opus-5-6", [BetaMessageParam::user("Hello")], 16000)
    .add_beta("compact-2026-01-12")
    .context_management(BetaContextManagementConfig::new().add_edit(BetaCompact20260112Edit::new()));
```

Send it through `client.beta().messages()`, and keep the `add_beta` call, because the SDK doesn't add the header for you.